**Tool code that keeps running after an interrupt**

An interrupt can arrive in the middle of a slow tool run. In Claude Managed Agents (beta) with async tools, the server may give up on the call at that point, yet the client's code continues, and a self-hosted worker may still carry out the call too. Whatever result the client sends afterward is ignored. Watching for the server's error result is how a client notices that the server has closed the call.